Deals closing about five days faster, leads that arrive better informed, and a higher rate of conversion into sales opportunities than the old contact form produced: these are the results that Anthropic's sales team counted as the most impactful change to its inbound process. The claim comes from Carl Johnson, an Anthropic sales development leader, who wrote on September 30, 2026 that escalated customers became opportunities more than twice as often as form leads. He credited the buying agent, a chat experience for prospective buyers that Anthropic built on Claude Managed Agents (beta).